**Q: Structured outputs on the Claude API: the first call after a deploy is slow, and so is the first call after a quiet spell. Later calls are fine. Why?**

That pattern matches schema compilation. With structured outputs, the feature that enforces a response shape through a schema, a new or changed schema pays a one-time wait while it compiles. A deploy that edits the schema triggers that wait. The compiled schema then stays cached only for a while after its last use, which fits the slow call after an idle period.

Limit how often you pay it by keeping schemas stable and keeping the tool set stable as well. Don't generate schemas per request, because each new one has to compile.